**What are all the ways to hand arguments to `anthropic.messages.create` in the Anthropic Ruby SDK, and do they send different requests?**

There are three, and they are equivalent. You can build typesafe objects, use plain hashes, or splat a full params object. Hashes work, but they are not typesafe.

```ruby
anthropic = Anthropic::Client.new

# 1. Typesafe objects
anthropic.messages.create(
  max_tokens: 1024,
  messages: [Anthropic::MessageParam.new(role: "user", content: "Hello, Claude")],
  model: Anthropic::Model::CLAUDE_OPUS_5_6
)

# 2. Plain hashes
anthropic.messages.create(
  max_tokens: 1024,
  messages: [{role: "user", content: "Hello, Claude"}],
  model: Anthropic::Model::CLAUDE_OPUS_5_6
)

# 3. A splatted params object
params = Anthropic::MessageCreateParams.new(
  max_tokens: 1024,
  messages: [Anthropic::MessageParam.new(role: "user", content: "Hello, Claude")],
  model: Anthropic::Model::CLAUDE_OPUS_5_6
)
anthropic.messages.create(**params)
```

For typesafe request parameters under Sorbet, use `Anthropic::MessageParam.new` in place of a hash. In the third form, note the double splat (`**`) in front of `params`.